Ben has several Claude Code jobs going on his workstation, one of them running in the background. He remembers that typing the sign-out command into a background job once did nothing at all, and he is about to try it again just to see.

He should stop first, because the result is now far-reaching. Claude Code 2.1.323 (November 12, 2026) changed `/logout` in a background session, where it previously had no effect, to behave as it does in a terminal. It now:

- signs out every session on the computer,
- deletes stored MCP logins (sign-ins to connected tool servers) and plugin secrets, and
- ends the session.

If Ben runs `/logout` there, his other sessions on that workstation are signed out too. It is the right command when he wants the whole computer signed out, and the wrong one for an experiment.